**Can a server's output rewrite the terminal during inspection?**

If a Model Context Protocol server puts terminal control characters into a name, a description, a result, a resource, or an error message, those characters show up on screen as readable text instead of acting on the terminal. This protection applies to all server-supplied content displayed by the MCP Inspector TUI, the terminal client of the MCP Inspector, which escapes such characters.